Five checks decide whether a competitor-pricing report passes in one Claude Managed Agents (beta) example. There is exactly one `report.md` in `/mnt/session/outputs/`. Each claim has a source URL. A summary table gives every competitor a row. Prices are current as of the run date, with each row naming where it was read. No placeholder text, TODOs or empty sections are left. Written as a Markdown list in a string and sent as the text `rubric` of a `user.define_outcome` event, these checks make up a starter rubric, which the developer is expected to adjust.